Anthropic's webinar "The Future of AI at Work: Introducing Cowork" offers a look at the future of AI at work, which it describes as one where Claude "doesn't just answer questions, but actually does the work alongside you." One of its topics is what agentic AI actually looks like in practice. The webinar frames agentic AI as the difference between asking questions and getting work done.